**What happens to a note written in a session's last moments**

A memory file edited just before a self-hosted Claude Managed Agents session finishes isn't left waiting for the next periodic sync. On a normal ending, one more sync runs, and outstanding uploads get as long as 30 s to flush. Only afterwards are the local memory store directories removed from `/mnt/memory/`. This end-of-session teardown is the job of `EnvironmentWorker`, the SDK worker available for Python, TypeScript and Go, and it never runs if the worker process is killed.